**My event stream shows the advisor's reply as redacted. I assume that means my agent got no advice and the consultation was wasted?**

That isn't what a published run showed. In Claude Managed Agents (beta header `managed-agents-2026-04-01`), whether you can read a consultation depends on the advisor model: when Anthropic policy withholds its output, the delivery event carries `[{"type": "redacted"}]` placeholder blocks in place of text.

In the Claude Cookbook advisor example, published July 23, 2026, the delivery from the `claude-opus-5` advisor appeared redacted on the client's stream. The working model nonetheless reported building the advisor's feedback into its refunds API design, listing changes such as a claim, execute, finalize lifecycle for idempotency keys. The turn ended with `stop_reason=end_turn` after one consultation.